**A build log of roughly 400 lines goes back to Claude as a late result. Should my token estimate cover only the log text?**

Budget a little more than the log. With async tools on the Claude API, the API attaches short text of its own to running results (a `tool_result` with `status: "running"`) and to late results (results sent afterward for a call that was already answered as running). That added text counts toward input tokens.

In a late result, the addition grows with the output: one or two tokens per line. A 400-line log therefore picks up about 400 to 800 input tokens from its lines. Your application has no work to do here, because it neither writes this text nor parses it.